# Troubleshooting: Claude Code can't detect the Claude in Chrome extension (Google Chrome)

**Symptom.** You enabled Chrome integration in Claude Code, for example with `claude --chrome`, and the extension isn't found.

**Rule out unsupported setups.** The integration requires extension version 1.0.36 or later, a Pro, Max, Ultra, Team, or Enterprise plan, and a `/login` sign-in. API keys, `claude setup-token` tokens, third-party providers, and WSL aren't supported.

**If this is your first attempt,** restart Chrome. On first enablement, Claude Code installs a native messaging host configuration file, and Chrome reads that file when it starts. A restart lets Chrome pick up the new configuration.

**Otherwise, work through these checks:**

1. Open `chrome://extensions` and confirm the extension is installed and enabled.
2. Run `claude --version` to confirm Claude Code is up to date.
3. Make sure Chrome is running.
4. Run `/chrome` and select "Reconnect extension".
5. Restart both Claude Code and Chrome if the problem remains.

**Don't wait for the setup tab to return.** The browser tab that prompts you to connect the extension opens only on the first install of the host file. When a later session rewrites the file, such as after you switch builds or config directories, Claude Code doesn't open that tab again.

**Still failing?** Verify that the host configuration exists for Google Chrome:

- macOS: `~/Library/Application Support/Google/Chrome/NativeMessagingHosts/com.anthropic.claude_code_browser_extension.json`
- Linux: `~/.config/google-chrome/NativeMessagingHosts/com.anthropic.claude_code_browser_extension.json`
- Windows: look under `HKCU\Software\Google\Chrome\NativeMessagingHosts\` in the Windows Registry